Three developers share a rules assistant for a board-game café, and nobody can say who last changed its configuration. The settings were pasted into a chat thread months ago, and the copies have drifted apart. They want the agent's definition to sit beside the application code, tracked the same way.

The `ant` CLI, Claude Platform's command-line tool, covers this with `ant apply`. The command lets a team keep Claude Managed Agents resources, such as agents and environments, as files in a repository, which puts them under version control. The café's agent could live in a file such as `./agents/rules-helper.md`. After `ant apply` has run, the resource IDs can be read from `claude-lock.json`, and the team can use the agent and environment IDs to start a session from the shell.